The cold-start-interview skill for Anthropic's `regulatory-legal` plugin (`claude-for-legal` repository) requires a review before the practice profile, the plugin's configuration file, is written. Claude is to list every question that was skipped or answered with a placeholder and say: "Before I write your configuration, here's what's still open: [list]. Want to fill any of these now, or leave them as placeholders?" It then waits for the reply. The skill forbids silent gaps, so each placeholder has to reflect a deliberate choice by the user to skip.